**`anthropic-version` and `anthropic-workspace-id` on Create Skill**

`anthropic-version` and `anthropic-workspace-id` are the two headers listed for the Claude API's Create Skill endpoint, `POST /v1/skills`, which builds a Skill from uploaded files. Each one takes a string, and each is optional. Example requests set `anthropic-version: 2026-10-21`, and the example for Claude Platform on AWS also sets `anthropic-workspace-id: $ANTHROPIC_AWS_WORKSPACE_ID`.